A freelance translator is building a helper that looks up terms on a client's glossary server. The server demands OAuth, and she would like one trial call before writing any sign-in code.

The MCP inspector can produce an access token for testing Claude's MCP connector (beta), the Messages API feature that calls remote Model Context Protocol servers. With Node.js installed, she runs:

```bash
npx @modelcontextprotocol/inspector
```

1. In the left sidebar, set **Transport type** to **SSE** or **Streamable HTTP**.
2. Enter the glossary server's URL.
3. Click **Open Auth Settings** in the right area.
4. Click **Quick OAuth Flow** and authorize on the OAuth screen.
5. Under **OAuth Flow Progress**, click **Continue** until **Authentication complete** appears.
6. Copy the `access_token` value.

That value goes into the `authorization_token` field of the server's entry in `mcp_servers`. The finished helper must complete OAuth before each API call needs it and refresh the token as needed.